A flashcard maker for medical students turns lecture notes into cards with the Claude API. After a prompt edit, the eval's single quality number barely moved, yet the developer can see that the cards became tidier while some facts went wrong. The gain and the loss cancelled out inside one score.

Atomic checks fit this case. Score each independent property as its own metric:

```
{correct, formatted, concise}
```

Compared with one blended number, separate metrics are more reproducible, easier to calibrate, and diagnostic: the edit would have shown up as `formatted` rising and `correct` falling.

When a model does the grading (an LLM judge), prefer a separate judge call per property. One call asks only whether the card's facts are right, another checks the layout, and a third checks brevity.